A freelance web developer has an accessibility checklist written as a skill and wants it applied away from his crowded main Claude Code conversation. He has seen two setups for this and can't tell them apart.

The two are inverses. With the `skills` field in a custom subagent, the subagent controls the system prompt and loads the skill's content:

```yaml
---
name: a11y-reviewer
description: Reviews pages for accessibility problems
skills:
  - a11y-checklist
---
```

With `context: fork` set in the skill itself, the skill's content is injected into the agent you specify. The first setup fits when he wants to write a reviewer's system prompt and supply the checklist as knowledge. The second fits when he starts from the skill and picks an agent for it.

Either way, the subagent starts without his conversation history.